Kenji does infrastructure work on a Windows laptop and runs his Linux tools through WSL. He connects Claude Code to an MCP server, an external service that gives Claude tools, and pulls Prometheus range query results. He expected a chart, but none appears.

Automatic charts for MCP results in a supported time-series format come from `cc-plugin-easel`, the charts mod built into Claude Code. That mod requires macOS or Linux outside WSL, so Linux inside WSL doesn't qualify.

To meet the platform requirement, Kenji runs Claude Code on a Mac or on a Linux machine that isn't WSL. There he runs `/plugin` and searches the **Built-in** tab for `cc-plugin-easel`, or the **Installed** tab before v2.1.333. He also needs a claude.ai subscription sign-in and Claude Code v2.1.321 or later, or v2.1.326 or later on Team and Enterprise.